**Effect of `user.tool_result` on a capped session**

`user.tool_result` is accepted by a Claude Managed Agents (beta) session that has reached its budget, and `user.custom_tool_result` is as well. Acceptance does not restart anything. The platform records the settled result without making a new model request, and the session stays paused at its spend cap. Progress returns only when a session update changes the budget or removes it.